An AI model like Claude writes its response one word at a time, but it does not think one word at a time. The word-by-word pace describes how the text is written, and it should not be read as a description of the thinking. Claude Academy states this about AI models generally, not about a particular Claude version, in the video "What happens when you talk to AI?"